The `amount` inside `max_list_cost` sets how much a Claude Managed Agents (beta) session may spend under its session budget, and its unit is cents. Read the value as dollars only after dividing by 100. An amount of `"25000"` is $250.00, not $25,000, and `"500"` is $5. This fragment of a budget shows the $250.00 case:

```json
"max_list_cost": {"amount": "25000"}
```

The budget is set at session creation and includes the spend of workflow runs.